The `lesson.json` pipeline in the `k12-lesson-plan-creation` skill (anthropics/k12-teacher-skills) is for the lesson's document set: pages a student or teacher reads or writes on. An artifact whose value depends on its form, such as exact card dimensions for cutting or poster-scale type, belongs outside it. On the Word path it becomes its own file in whatever format produces the best version, for example a print-ready PDF; on the canvas it is another artboard. It takes shared content from `shared`, the file's content registry, so pages can't drift, and it is named in Materials like any other page.